**Q: I've never used Zoom's transcription service. What are the steps from having nothing to having a saved transcript?**

The `scribe` skill in the partner-built Zoom plugin for Claude lays out five steps for Zoom AI Services Scribe:

1. Get Build-platform credentials and generate an HS256 JWT.
2. Choose a mode: fast mode for one short file, or batch mode for stored archives and large sets.
3. Submit the transcription request.
4. For batch jobs, either poll job and file status or receive webhook notifications.
5. Persist and post-process the transcript JSON.

Step 4 is written for batch jobs, which run asynchronously. Fast mode is a synchronous call for a single file.